A startup sells a log-forwarding connector that ships Claude events to customers' monitoring systems. Its parser validates each event against a fixed list of known kinds and halts on anything else, so a newly introduced kind of event would stop the whole pipeline.

Handlers for the Compliance API Activity Feed (`GET /v1/compliance/activities`) should be forward-compatible, meaning that they keep working when new activity types ship. Each activity has a `type`, such as `claude_chat_created`, and an `actor.type`, such as `user_actor`, that says who or what performed it. A handler should pass unrecognized values of either one through, and it should ignore fields that it does not expect.

For the connector, that means adding a default branch that forwards unknown `type` and `actor.type` values as received, and relaxing validation so that an extra field is not treated as an error.